The `container.skills` list turns on Agent Skills for a Messages API request on the Claude API. Each entry carries two values, the Skill's `type` and its `skill_id`, and the request must also include the code execution tool, whose container runs the Skills. Pre-built Skills use a `skill_id` of `pptx`, `xlsx`, `docx` or `pdf`. Custom Skills, which you upload through the Skills API (`/v1/skills` endpoints), are listed in exactly the same way.